**MCP directory entries without a `url`**

The cowork-plugin-customizer skill in Anthropic's anthropics/knowledge-work-plugins repository notes that some MCP directory entries have no `url`. The reason is a dynamic endpoint, which the admin provides when connecting the server. A plugin's MCP config can still reference these servers by name: if the MCP server name in the config matches the directory entry name, it is treated the same as a URL match.